**From finished draft to proven skill**

You have written a `SKILL.md` file and want to know that Claude picks it up and does better work with it. Begin locally by checking the files in the skill folder. If Claude Code is available to you, try the skill there next. Uploading comes after that, followed by confirming that Claude actually loads the skill. The last step is measuring whether Claude's output improves. That progression, from file checks through to measurement, is the recommended order for testing a custom skill for Claude.